A search result reaches an agent in Claude Managed Agents only when two filters accept it. One is the `allowed_domains` or `blocked_domains` list on the agent's `web_search` tool. The other is the organization's web search domain restrictions, honored by sessions from October 14, 2026. Those restrictions are set on the Claude Console's Capabilities page, which also holds **Allow web search**, a setting that sessions began to respect on October 6, 2026.